`eks`, `aks`, and `generic` are the three `platform` values that permit `runc` sandboxes in self-hosted Claude Managed Agents on Kubernetes. The setting lives in the sandbox values file, `cma-values.yaml`, and `runc` is the standard container runtime. The cluster itself must be outside Google Kubernetes Engine (GKE). Choosing `runc` lifts only one condition, the need for a sandboxed runtime such as gVisor or Kata. Every other item in the requirements for other clusters still applies.